At one point in Claude's single sign-on setup for Google Workspace, the WorkOS setup flow in the Claude organization's settings asks for an upload of identity provider (IdP) metadata in XML form. The file comes from Google. An admin gets it by opening the Google Admin console, choosing Apps → Web and mobile apps → Add app → Add custom SAML app, and entering "Claude" as the name. The next screen of this custom SAML app offers the IdP metadata XML for download.